**Q: How long will the Claude apps gateway wait on an unresponsive upstream? I assumed 120 seconds across the board.**

That figure covers only `provider: anthropic` upstreams. For those, the gateway waits for a response to start for as long as `timeouts.upstream_ttfb_ms` specifies, and the default is 120 seconds.

Every other provider, such as `bedrock`, `vertex`, or `foundry`, gets up to one hour. You can shorten that wait for streaming requests by setting `timeouts.upstream_ttfb_ms` in `gateway.yaml`, provided the gateway is v2.1.295 or later. Non-streaming model requests to those providers wait up to one hour whether or not you set it.